The identities that Anthropic uses in your Enterprise Frontier Safeguards (EFS, in beta) bucket are barred from two things: reading Transcripts, the readable copies of prompts and responses, and writing or changing your Safety Case Responses. Anthropic can read Safety Cases and your Safety Case Responses there. These limits are the same for Amazon S3 and Google Cloud Storage buckets, and on Amazon S3 the reading is done through the review role.